Lena works in revenue operations and maintains the starting layouts that her sales team reuses for each deal. A new rep asks her which fields go with the enterprise layout, and she would like to look that up through Claude.

Those layouts are Valuecase templates, from which personalised spaces (digital sales rooms and onboarding spaces) can be created. The Valuecase App on the Claude marketplace connects Claude to a Valuecase workspace, and its template and property tools include `get_template`, `get_template_space_properties`, and `list_space_properties`. By name, `get_template` retrieves a template, `get_template_space_properties` retrieves the space properties tied to a template, and `list_space_properties` lists space properties. The rep's question about the enterprise template points to the second tool. These three sit alongside the app's stated ability to spin up spaces from templates and set custom properties.